To keep files small, a bike shop's developer exports only the failed test questions for the shop's Claude-based repair quote chatbot, and she keeps the grading criteria in her head.

Both habits clash with hillclimb state schema v2, the format of the `state.json` that a Claude API hillclimb eval passes to the renderer of `report.html`. Two required arrays are involved. `examples` (`Example[]`) holds every row in the eval set, passes included. `metrics` (`Metric[]`) defines what each of those examples is graded on.

Her fix is to export all test questions into `examples` and to spell out the criteria as metrics:

```json
"metrics": [
  { "id": "right_part", "kind": "binary" },
  { "id": "clarity", "kind": "judge", "scale": 5 }
]
```

Each metric's `id` is required. A `kind` is `"binary"`, `"float"` or `"judge"`, and `scale` is set here because the default upper bound for a judge metric is 10.